**Proxy-only egress and IdP requests**

Proxy-only egress is a Claude apps gateway mode (v2.1.277 or later) in which the gateway sends hostnames to the forward proxy without resolving them. While it is active, identity provider (IdP) requests follow the proxy unless `oidc.use_proxy: false` is set in `gateway.yaml`, and the proxy receives each IdP hostname unresolved. The gateway doesn't check the address a proxied hostname resolves to, so turn the mode on only when the proxy's allowlist is at least as strict as the gateway's own check.